# How to roll out a code intelligence plugin to a team in Claude Code

A code intelligence plugin links Claude Code to a language server for definition lookups, reference searches, and type errors. These steps use TypeScript, and the official marketplace also has plugins for Python, Go, Rust, and other common languages.

**1. Check network access.** The official marketplace is hosted on GitHub, so installing from it requires that the machine can reach GitHub. If the team works on a restricted network, add the marketplace from an internal Git host or from a local path instead.

**2. Put the language server on every machine.** Each plugin depends on its language's language server binary, and every developer who uses the plugin needs that binary on their own machine.

**3. Install the plugin.** Start Claude Code in a terminal:

```shell
claude
```

Then enter the following at the Claude Code prompt:

```shell
/plugin install typescript-lsp@claude-plugins-official
```

Developers who work in the VS Code extension or the desktop app can install the plugin from there.

**4. Enable it for the repository.** Add the plugin to the `enabledPlugins` project setting to turn it on for everyone working in the repository.

**5. Tell teammates to install it themselves.** The `enabledPlugins` entry does not perform the installation. Each person still installs the plugin, so the announcement to the team should include the `/plugin install` command, a reminder about the language server binary, and, on a restricted network, the location of the internal Git host or local path for the marketplace.